Building the next module waits behind verifying the last one in the Code Modernization plugin. A module that has been built is not treated as finished on that basis alone; it needs a PROVEN verdict from `verify` and a person's signature, and a verdict without the signature is not enough. Claude receives both instructions, to hold back the word "done" and to recommend `verify` first, from the `modernize-status` command.